A service that creates Zoom meetings at high volume should not rely solely on the response to each REST request to know a meeting's state. State should instead be event-sourced or projection-based, meaning that it is derived from events such as webhooks and kept in a meeting state store. The Zoom plugin (`partner-built/zoom-plugin` in anthropics/knowledge-work-plugins) sets this down as one of the Distributed State Rules in its distributed meeting fallback architecture.